With AWS credentials (an access key ID, a secret access key and a session token), a region and a workspace ID, a skill's versions can be retrieved like this:

```bash
curl https://aws-external-anthropic.$AWS_REGION.api.aws/v1/skills/$SKILL_ID/versions \
    -H 'anthropic-version: 2026-10-21' \
    --aws-sigv4 "aws:amz:$AWS_REGION:aws-external-anthropic" \
    --user "$AWS_ACCESS_KEY_ID:$AWS_SECRET_ACCESS_KEY" \
    -H "x-amz-security-token: $AWS_SESSION_TOKEN" \
    -H "anthropic-workspace-id: $ANTHROPIC_AWS_WORKSPACE_ID"
```

The region appears in both the hostname and the SigV4 signing string, while the session token goes in `x-amz-security-token`. This is the form that the List Skill Versions call takes on Claude Platform on AWS.